Because each plugins request replaces a Claude Tag Bundle's whole plugin list, a batch must contain the plugins already present along with a few new ones. Batching this way is the approach after a request that added many plugins has failed. Check the list before resending, since the change may have gone through, and keep exponential-backoff retries limited. The failure in question is a `503` from the Claude Tag API (a beta for Claude Enterprise organizations only), returned when Anthropic was unable to read the list or finish a check.